**Q: Got a 409 creating a dream in the Claude API. What triggers it?**

The beta Dreams API returns `BetaTargetStoreHeldErrorObject` with status 409 when two conditions hold. The create request sets `output_behavior` to `update_existing`, and another dream that writes into the same memory store hasn't fully stopped.

That other dream is `pending` or `running`, or it has just stopped and is still finishing its last writes. The error carries `type: "conflict_error"` and an optional `message` string, and the response sets the `x-should-retry` header to `false`. A dream is an asynchronous job that reorganizes a memory store using past sessions, and `output_behavior` decides which memory store it writes its result to.